While adapting Anthropic's example ticket routing prompt for a bakeware shop, a developer splits the labels at every comma and slash and sets up six queues. That misreads the prompt, which defines three.

The example gives Claude a closed list of valid intents, the categories a ticket may receive. Each one has its own `<intent>` tag, and all of them sit inside an `<intents>` block:

```text
The valid intents are:
<intents>
<intent>Support, Feedback, Complaint</intent>
<intent>Order Tracking</intent>
<intent>Refund/Exchange</intent>
</intents>
```

The tags mark where each label begins and ends. `Support, Feedback, Complaint` is one combined label, commas included, and `Refund/Exchange` is also a single label. The shop's code that handles replies from the Claude API should therefore map three whole strings to destinations: help requests, praise and complaints share one, delivery questions get another, and refunds and exchanges take the third.